**Q: For `/eval-builder`, I figured I'd have to dig through years of commits and hand-pick buggy PRs. Is the test set just a list of bad pull requests that I supply?**

Claude does the searching, and the set holds more than bad pull requests. In Claude Code's `/eval-builder` (public beta), a test set is a list of past pull requests to run `/code-review` on. Some of them introduced a bug that you fixed later. The rest are healthy, meaning that they have no known bug.

To build the set, tell Claude where you record incidents, or have it rely on Git history alone. Claude then finds up to three pull requests that introduced a bug, along with similar healthy ones, and you check them.